The worker-as-MCP-client approach in Claude Managed Agents (beta) self-hosted sandboxes lets an agent use a Model Context Protocol (MCP) server that only your network can reach. Your worker, the process running in the sandbox, connects to the server itself, and the server's tools are declared on the agent as custom tools (tools that your own code runs) in place of using the MCP connector. Nothing from outside your network has to connect inward to the server. Anthropic does still get the declared tool definitions, the input of every call, and the result that the worker posts.